**Q: Do first-time QuickBooks users who begin in Claude actually get as far as linking a bank? Any numbers?**

A: Most do within a week, according to Anthropic. When it launched the QuickBooks in Claude plugin with Intuit on December 8, 2026, Anthropic reported that among customers new to QuickBooks who start in Claude, 62% connected a bank account in their first week. The figure applies to that group, newcomers who begin in Claude, and not to QuickBooks customers in general. Connecting a bank is part of the plugin's setup help: it can walk a newcomer through creating an account, then assist with connecting bank accounts and cards.